**`W3CTraceContextPropagator.inject` for Claude API requests from Java**

`W3CTraceContextPropagator.getInstance().inject(...)` writes the active span's trace context into request headers. It is used when Java code calls the Claude API without the Anthropic SDK, over raw HTTP or another client, and the API spans should connect to your own OpenTelemetry traces. The arguments are the current context, the request builder, and the method that sets a header on that builder.

```java
W3CTraceContextPropagator.getInstance().inject(Context.current(), requestBuilder, HttpRequest.Builder::header);
```